**Q: We're moving our books from Xero to Zoho Books. I assume the month-end close in Anthropic's Small Business plugin follows the same steps either way. Is that right?**

Yes. The month-end-prep skill in the Small Business plugin (GitHub repository anthropics/knowledge-work-plugins) has a Zoho Books reconciliation reference that it describes as a sibling of its QuickBooks and Xero references. The close sequence is the same and so is the packet, the set of close materials that the skill assembles. Two things change: the reads, meaning the data Claude is told to pull from the ledger, and the "needs attention" signal. They differ because the Zoho Books connector exposes a different surface. For example, it offers no reports and no bank feed.